A product manager at a payroll software firm was asked who her spring launch was for, and all she could say was "small businesses." That answer gave her copywriter nothing to work with.

The campaign-plan skill in the marketing plugin of Anthropic's knowledge-work-plugins repository, run with `/campaign-plan`, asks for an audience specific enough to guide messaging and channel decisions. It defines one along four dimensions:

- **Demographics**: role or title, seniority, company size and industry.
- **Psychographics**: motivations, pain points, goals and objections.
- **Behavioral**: where people consume content, how they buy and what they have engaged with before.
- **Buying stage**: whether they are unaware of the problem, researching solutions or ready to buy.

Working through the four would take her from "small businesses" to a named role at a stated company size, with known objections, reading habits and readiness to purchase.